A linguistics student understands her statistical model well enough to run it, yet every time she tries to describe it aloud her roommate looks lost. Her plan so far is to rush past that slide.

When preparing a research presentation in Claude.ai, a good starting point is the material that she can't explain. She tells Claude which parts of her own research she finds hard to put clearly, and Claude can help articulate those complex concepts with clear language and relevant analogies. With her paper uploaded, she might write: "I struggle to explain how my model separates speaker differences from regional differences. Help me say it plainly for an audience of students and professors, and suggest an analogy." She can then work that wording into her speaker notes.